The 3:00 PM to 3:45 PM slot on May 7, 2026, is when Anthropic's Matt Roknich was scheduled to speak at a workshop in San Francisco, USA. That workshop belonged to Code w/ Claude 2026 San Francisco, the developer conference held by Anthropic, and its length matched the time limit in its title, "Agent Battle: Mine the most diamonds in 45 minutes."